**Retrying in the hope of getting a reason**

A developer gets a declined Claude API request with no stated reason and resends it, expecting the second response to say more. It won't. Some refusals match none of the named refusal categories, and for those, `category` and `explanation` are both `null` on the first attempt and remain `null` on a retry. The application should display a message that it wrote itself. What triggers that message is `stop_reason` having the value `refusal`, the check that works whether or not a category is present.